# Design note: what a deferred-work record holds in a local session exporter

Our exporter reads local sessions (sessions run on users' machines) from the Compliance API. Some 503 responses push work to a later run, and this note fixes what we save for that run. We save what to fetch and never a `page` value.

| Trigger | Record |
| --- | --- |
| Retention overrides 503 on the list endpoint | The skipped `created_at` range, or a flag to restart the listing |
| Retention overrides 503 on retrieve or messages | The session ID |
| Recurring "Captured content" 503 on messages, organization uses a customer-managed encryption key | The organization and its unfinished session IDs |

**Retention overrides.** On the list endpoint the message says `for this page`. We either restart later without `page`, or shrink the `created_at` window until a request succeeds and export the gap separately on a later run. On the retrieve and messages endpoints it says `for this session`. We pass over that ID, finish the export and retry the session on a later run.

**Customer-managed key.** We treat the recurring error as persistent and halt transcript walks for that organization, and someone checks the key in the key management service. Transcripts in other linked organizations continue, as does session metadata for every organization.

**Why no cursors are stored.** The two kinds of cursor age differently, and neither survives deferral safely:

- A messages cursor expires 24 hours after the first page of its walk, so a revisited session starts over without `page`.
- A list token older than 24 hours is still accepted. It is re-evaluated against the current retention boundary, though, so resuming a parked listing with it can skip sessions.